`drop_block` makes the Claude API discard `thinking` blocks that fail the preserved-thinking check, which requires each replayed block to match the system prompt, tools and earlier messages that produced it. It does not fix the mismatch. The visible failure, a 400 error, is exchanged for the silent loss of that reasoning, while the edit that caused the problem remains in the application. Anthropic's migration guide for Claude Fable 5.2 calls it a stopgap.